**Self-test on Claude Managed Agents settings, with answers (Python SDK)**

**1. A `user.define_outcome` event omits `max_iterations`. What limit applies, and would 25 be valid?**
The default of 3 applies. The ceiling is 20, so 25 is out of range. The field counts the rounds of the outcome loop, in which the harness grades each iteration against the developer's rubric and the agent revises until the work passes.

**2. An agent needs the `auto` permission policy on its built-in toolset and on a custom tool. Are the two written alike?**
The value matches but the position differs. The `agent_toolset_20260401` entry uses `"default_config": {"permission_policy": {"type": "auto"}}`. A `"type": "custom"` entry takes `"permission_policy": {"type": "auto"}` directly as a top-level key. With `auto`, a call can pause for approval; answer `deny` when nobody is watching, and never approve every paused call.

**3. A research job will visit sites that nobody can name beforehand. Which networking mode covers it, and at what cost?**
Besides `limited` there is `unrestricted`. It opens full egress for the whole sandbox rather than for the web tools alone. Offer it to the user with that warning instead of choosing it for them, and keep secrets and sensitive files out of the sandbox if they accept.

**4. Write the resource entry that mounts the `main` branch of a GitHub repository in a session.**

```python
{
    "type": "github_repository",
    "url": "https://github.com/owner/repo",
    "mount_path": "/workspace/repo",
    "authorization_token": os.environ["GITHUB_TOKEN"],
    "checkout": {"type": "branch", "name": "main"},
}
```

The token comes from an environment variable, and `checkout` selects the branch by name.